A head of analytics at a multinational has one small team and offices in many countries. Before proposing a desktop AI rollout, he wants to hear from a company that did it without signing a new supplier or building much infrastructure.

Hanwha Solutions gave such an account in Anthropic's June 22, 2026 announcement of the full Claude Desktop experience on AWS, Google Cloud, and Microsoft Foundry. Sarang Oh, its Analytics/AI Team Leader, said: "We rolled out Claude Desktop fast through our existing cloud environment — no separate vendor contract. Our own LLM Gateway let one team deploy it to hundreds of users worldwide, with no heavy infrastructure build-out."

The speed and scale are Oh's description of Hanwha Solutions' own rollout, and the LLM Gateway in the quote is the company's own.